The pre-meeting skill in Anthropic's Claude for Financial Advisors plugin preserves provenance: where a connected system said where its answer came from, the prep doc keeps that information. A citation returned after a value has two permitted positions, either beside the figure or in a numbered note under the table, with the figure pointing to that note. Claude is instructed never to move the citation to another figure and never to drop it. The aim is that the advisor, or anyone reviewing the doc, can check a figure against the system that gave it.